The `MFG_*` environment variables of the Claude for Manufacturing plugin each hold one of five commercial values:

| Variable | Value it holds |
|---|---|
| `MFG_LABOR_RATE` | Labor rate |
| `MFG_BURDEN_RATE` | Burden / overhead rate |
| `MFG_MARGIN_RULES` | Margin rules |
| `MFG_DOWNTIME_COST_PER_HOUR` | Downtime cost per hour |
| `MFG_SCRAP_COSTING_BASIS` | Scrap costing basis |

The mapping is defined in the plugin's `shared/secret-config.md`, which pairs each variable with a plant profile field for the same value.